A theatre company's production agent faces different side tasks for each show: period costume research one month, rigging notes the next. Nobody can predict which helpers to build ahead of time.

In Claude Managed Agents (beta), the `multiagent_20261001` block already lets agents be defined on the spot. Both `subagents` and `workflows` have an `inline_agents` member whose default is `{"type": "enabled"}`. Under `subagents`, the production agent may delegate to agents it defines itself, in addition to any on its roster (`predefined_agents`). Under `workflows`, a workflow, the program the agent writes to run many agents in phases, may define agents of its own. Written out in Python:

```python
multiagent={
    "type": "multiagent_20261001",
    "subagents": {"type": "enabled", "inline_agents": {"type": "enabled"}},
    "workflows": {"type": "enabled", "inline_agents": {"type": "enabled"}},
}
```

Leaving `inline_agents` out gives the same result. Amazon Bedrock supports only the `coordinator` type.